**Turning a repeated process into a slash command**

A review you perform on every branch can follow identical orchestration each time once it exists as a `/<name>` command in Claude Code. Getting there starts from a dynamic workflow that Claude already wrote, meaning a script that coordinates many subagents. Its script is kept through a save dialog where Tab switches between the project and personal locations and Enter confirms, after which later sessions can invoke it. To open that dialog, type `/workflows`, pick the run, and hit the `s` key.